A fitness coaching app sends Claude each member's question along with their profile and a summary of earlier chats. The developer's test set is one column of questions, which leaves out much of what production requests contain.

Each eval case, one test example run through the app, must carry everything the app's entry point actually consumes. Often that is just a prompt string. It can also include attached files or images such as a PDF, user metadata or a profile, summarized memory of prior conversations, a conversation prefix, or a path to a docker image or workspace for an agent.

The useful question is what one request carries besides the text. Here the answer is a profile and a memory summary, so every case gets both. No fixed schema is forced on the cases; their shape follows the app.